`base44-troubleshooter` is the skill in the Base44 plugin for Claude that troubleshoots production issues. It works from two kinds of records: backend function logs and workflow run history. The plugin's marketplace listing says to use it when investigating app errors, when debugging function calls, and when diagnosing why a scheduled job or automation failed.